**Fail-closed Claude Code startup from the first launch, independent of the cache**

On a first launch no server payload has arrived yet, and a fail-closed flag delivered by the server is only read from cached settings. To have Claude Code fail closed from the first launch and without depending on that cached copy, put the flag in an MDM profile or system `managed-settings.json` too. An MDM-delivered value isn't ignored when server-managed settings exist, because any admin-controlled managed source can turn it on, unlike the normal precedence rule. The flag is `forceRemoteSettingsRefresh`, set to `true`.